**Getting canvas artwork into a Zoom Layers view**

To move a picture from an HTML canvas into a Zoom app's Layers view, draw it on the canvas first, then read the whole area back as pixels from the 2D context `ctx`. Encoding it as a base64 data URL is the wrong format. What Zoom expects, per the partner-built Zoom plugin's Layers API reference in Anthropic's knowledge-work-plugins repository, is a plain JavaScript `ImageData` object (width, height, pixel bytes), passed as the `imageData` option of the Zoom Apps SDK method `drawImage()`.

```javascript
const ctx = canvas.getContext('2d');
// ... draw on canvas ...
const imageData = ctx.getImageData(0, 0, canvas.width, canvas.height);
await zoomSdk.drawImage({ imageData, x: 0, y: 0, zIndex: 0 });
```